Users of a travel itinerary assistant often pause for a couple of minutes between messages. The developer sees the process on her server leave the conversation after about one quiet minute.

In self-hosted Claude Managed Agents (beta), the `ant` CLI worker's `--max-idle` flag controls this. It sets how long the worker waits while a session is idle. When the time is up, `ant beta:worker run` exits, or `ant beta:worker poll` moves on to the next work item in the queue. The default is `60s`, which matches what she sees. She can raise it, or set `0` to turn the timeout off:

```bash
ant beta:worker poll --max-idle 300s
```

Idle time with a `requires_action` stop reason does not count toward the limit. When `poll` uses an `--on-work` script, it ignores `--max-idle`, so the flag goes on the `run` command that the script starts.